An IT planner used to slow upgrade cycles is evaluating tools built on the Model Context Protocol (MCP). He asks his vendor why the guaranteed notice before a feature disappears isn't several years.

The reasoning is recorded in SEP-2596, the Specification Feature Lifecycle and Deprecation Policy created 2026-04-17. The NYC maintainer meeting of March 31, 2026 floated a "one year supported plus one year deprecation" model. It recorded reluctance to commit to longer windows, given how quickly the agentic space is moving. The same discussion flagged even that model as a possible burden on SDK maintainers.

SEP-2596 kept a twelve-month floor because removal is permissive rather than automatic, so a feature can stay Deprecated as long as the ecosystem needs. The planner should budget for twelve months from the revision's release as the normal minimum and treat any extra time as the Core Maintainers' choice.